**Can I make a Claude API environment visible only to the account that owns it, instead of to everyone in our organization?**

Yes, through the `scope` parameter of the beta Update Environment method (`POST /v1/environments/{environment_id}`). The scope is the environment's visibility setting, and it has two string values. With `"account"`, visibility is restricted to the owning account only. With `"organization"`, the environment is visible to all accounts. To limit it to the owner, send:

```json
{
  "scope": "account"
}
```

To make it visible to all accounts, send `"organization"` in the same field. The parameter is optional, as are all body parameters of this Claude API method.